Ines, a data engineer, already works with Claude and wants it to help with the clusters and jobs her team runs in Dataproc. She wonders whether anything ready-made covers that work.

The Claude marketplace on claude.com lists a plugin named Dataproc, and its description matches her need: "Manage Dataproc clusters and jobs." Under "What's included", the listing shows one item, a connector that is also called Dataproc. That connector is labeled "Runs on your computer", so for Ines it would run on her own machine.

To get the plugin, she goes to https://claude.com/marketplace/plugins/dataproc and selects "Add to Claude", which opens in a new tab.